Before working on the code of the Anthropic SDK for PHP, a contributor needs to set up the development environment, and there are two routes. One is the bootstrap script, `./scripts/bootstrap`, and the other is `composer install`. The second command belongs to Composer, the tool that the anthropics/anthropic-sdk-php repository uses for dependency management.

```sh
$ ./scripts/bootstrap
# or
$ composer install
```